# Scheduled tasks in Claude Desktop v5.1231.0: status, retries, deletions and models

Version 5.1231.0 of Claude Desktop (2026-11-10) changed what scheduled tasks report and, on third-party (3P) deployments, how they cope with errors, file deletion and model lists.

## Run status

Scheduled tasks that run on the user's computer, in both Cowork and Code, gained a run status on their cards. A card could read "Last run failed", "Last run failed, will try again", "Needs input" or "Didn't run". For a run that was due but had not begun, the card could give the reason, for example "Waiting for its previous run to finish".

## Retries on 3P deployments

A run that failed on a server error from the provider or gateway, such as 500 or 529, before Claude responded was now retried. Retries ended six hours after the first failure. In the same change, a single refused token renewal stopped ending a sign-in through the gateway or identity provider.

## Deleting files on 3P deployments

A scheduled Cowork task shows a prompt before it deletes files in one of its own folders. The release added "Allow for 30 days" to that prompt, and choosing it let later runs delete there without asking. Administrators set the number of days with `mcpScheduledTaskApprovalLifetimeDays`, and the value `0` turns the option off.

## Model fallback on 3P deployments

A task or session could have been saved on a model that the `inferenceModels` setting does not list. From this version, it ran on the default model, meaning the first model in that list.